**Manual mode before Claude Desktop 19.28495.1**

Claude Desktop versions earlier than 19.28495.1 handle shell commands in **Manual** mode without a safety review on an LLM gateway deployment. In a Claude tab session on those versions, a shell command runs with no review and, by default, no approval prompt. Version 19.28495.1 and later differ: such sessions ask the model provider behind the gateway to review shell commands and the sub-agents that Claude starts, unless **Server-side Auto mode checks** is turned off.